**My Zoom Team Chat bot tracks per-user state in a JavaScript Map. I figure that's what production bots do too?**

They don't, according to the Team Chat samples reference in the partner-built Zoom plugin for Claude. It separates two cases. Simple bots keep state in memory using a Map or an Object, and the reference labels this the development approach:

```javascript
// Simple (development)
const userState = new Map();
```

Production bots keep state in a database, and the reference names PostgreSQL, MongoDB and Redis as options. Your Map matches the simple pattern, so under this guidance it suits a development bot, while a production version would move the same per-user state into a database.